`temperature`, `top_p`, and `top_k` are Messages API request parameters that Claude API version `2026-10-21` removes. Under that version, sending any one of the three makes the request fail with a 400 error. The rule applies to every model, so switching to a different Claude model does not avoid it. Code being moved to `2026-10-21` needs all three parameters taken out of its requests.